**Code walkthrough: a Python function that sorts Claude web fetch blocks**

Each call to the web fetch tool in the Claude Messages API leaves a `web_fetch_tool_result` block in the response. This plain Python function takes one such block, already parsed from JSON into a dictionary.

```python
def describe(block):
    result = block["content"]
    if result["type"] == "web_fetch_tool_result_error":
        return f"failed: {result['error_code']}"
    source = result["content"]["source"]
    if source["type"] == "base64" and source["media_type"] == "application/pdf":
        kind = "PDF"
    else:
        kind = source["media_type"]
    return f"{kind} from {result['url']} at {result['retrieved_at']}"
```

The first branch exists because the HTTP status says nothing about the fetch. The API answers 200 when a fetch fails, hands the error result to Claude, and the turn goes on. The outcome is in `content.type`: `web_fetch_result` for success, `web_fetch_tool_result_error` for failure.

On failure, the function returns the `error_code`. Two codes point at the URL string itself. `url_too_long` marks a URL beyond the 250-character maximum, and `invalid_tool_input` marks invalid input such as a malformed URL or a scheme other than HTTP or HTTPS.

On success, three fields matter: `url` is the address fetched, `content` is a document block holding the material, and `retrieved_at` is the retrieval timestamp. A PDF's document block has the source `{"type": "base64", "media_type": "application/pdf", "data": "..."}`, so its `data` is base64-encoded rather than readable text.

Success does not guarantee the newest version. The tool caches results for performance and to cut redundant requests, and that automatically managed behavior may change over time. Adding `"use_cache": false` to the tool definition gets fresh content at the price of higher latency. It needs `web_fetch_20260309` or later, which Microsoft Foundry deployments hosted on Azure do not offer.